# Troubleshooting Chat in Claude Desktop on 3P: files and memory

These entries cover Chat conversations in Claude Desktop on third-party (3P). Each conversation has a working directory on the device, and its `uploads/` folder holds the attachments.

**Claude sees a newer version of a file than the one I attached.**
An attachment isn't always an independent copy. Where the filesystem allows it, the app creates a hard link in `uploads/`, so changes that you save to the original while the conversation is open can show up in the conversation.

**`uploads/` contains text that I never attached.**
Check whether you pasted a long passage into a message. In version 20.12914.0 or later, the app saves a copy of each long pasted text in `uploads/`. This applies in tasks and in chats where Claude can run commands.

**Claude won't change a file in my project's folder.**
Project folders are read-only in Chat. Files that Claude creates during the conversation go to the `outputs/` folder of the working directory.

**Claude remembers nothing in a chat outside a project.**
Look at the app version first. Before version 20.3155.0, Claude uses memory only in conversations that are inside a project. Claude for Government has the same limit. From version 20.3155.0 in other deployments, Claude reads and updates your own memory in a conversation outside a project, and the project's memory in a conversation inside one. On those versions, also confirm that **Use memory in sessions** is on under **Settings > Your Claude**.